**Privileges of MCP servers connected through `mcpdo`**

Full user privileges go to any stdio MCP server that you connect with the experimental MCP Inspector client `mcpdo`, so one you don't fully trust should be contained. Process isolation is unnecessary for servers reached over HTTP or SSE, since none of their code runs locally. The credential that guards the `mcpdod` background process does not change any of this. That credential, the daemon token, decides who may give the daemon commands and places no restriction on a server's actions.